**Q: My auto memory file in Claude Code has grown huge. I assumed there was no size cap, but now I get a warning at start-up. What is it?**

There is a cap on loading. Auto memory's `MEMORY.md` has a load limit of 200 lines or 25KB. Claude Code 2.1.354 (December 21, 2026) added two signals for when the file is over that limit: a warning at start-up and a line in the output of `/status`.

The warning you saw means your file has passed either the line count or the size. A file can be short in lines and still exceed 25KB, or be small in bytes and run past 200 lines. You can check the status line at any time:

```text
/status
```